The vice president of sales at a commercial printing company must give her executives a number each week. They always ask the same follow-ups: how good could it get, how bad could it get, and what is being done about the shaky deals?

Anthropic describes a Claude command for sales teams that produces those answers:

```
/sales:forecast
```

It returns three cases: best, likely, and worst. Alongside them it gives one action per at-risk deal, which covers the executives' last question. Anthropic says the output comes in the format leadership expects and is ready for the forecast call.

The vice president can therefore bring a range to the meeting, with a single action attached to each deal that might slip.